**Need the full price sheet for Claude Fable 5.2, caching and batch included.**

All figures for `claude-fable-5-2` are per million tokens (MTok):

| Item | Price |
|---|---|
| Input | $8 |
| Output | $40 |
| Cache read | $0.20 (0.025x the input price) |
| Cache write, 5-minute | $10 |
| Cache write, 1-hour | $16 |
| Batch input | $4 |
| Batch output | $20 |

Claude Fable 5.2 succeeds Claude Fable 5.1 and costs less: the predecessor charges $10 input and $50 output per MTok. Treat the $0.20 cache-read figure as belonging to this model, because cache-read prices differ from one Claude model to another. Claude Fable 5.1, for example, charges $0.25/MTok.